**Q: I've got three Claude Code worktree sessions going and I'm tired of flipping between terminal windows. Is there a single view?**

The feature to look at is background agents. In Claude Code, background agents let you monitor parallel sessions from one screen rather than from separate terminals.

The setup you have now, one terminal per session started with a command like `claude --worktree feature-auth`, keeps edits from colliding, because each git worktree is a separate checkout on its own branch. Background agents address the other part of the problem, which is keeping an eye on those sessions in one place.